**Warning attached to the Create and Update telemetry destination actions**

`aws-external-anthropic:CreateAccountTelemetryDestination` authorizes `POST /v1/organizations/telemetry_destinations`, and `aws-external-anthropic:UpdateAccountTelemetryDestination` authorizes `POST /v1/organizations/telemetry_destinations/{id}`. Both deserve a careful grant on Claude Platform on AWS. One destination is able to export telemetry from all of the organization's workspaces, whichever region each is in. Give these two actions only to a principal that you would trust with that entire body of telemetry.